# Questions and answers on `matter.md` in the regulatory-legal plugin

**What is `matter.md`?**
It is the file that describes one client engagement, or matter, in the matter-workspace skill of the regulatory-legal plugin (anthropics/claude-for-legal). Each matter has a folder named by its slug, such as `acme-msa-2026`.

**What appears at the top?**
A work-product header comes first, and it varies with the user's role. It draws on `## Outputs` in the plugin config and on the `## Who's using this` section of the practice-level CLAUDE.md. Below it are the slug, the opened date, the status (active) and the confidentiality level, which is standard, heightened or clean-team.

**Where does a client's special term go?**
It goes under Matter-specific overrides, which covers departures from the practice-level playbook that apply to that matter alone. One example in the template is "Governing law: must be English law, not Delaware." The other sections are Parties (client and counterparty), Matter type with a one-line rationale, Key facts in 2–5 sentences including what sets the matter apart from the default playbook, Related matters and Notes on confidentiality.

**How can a user see all matters at once?**
With `/regulatory-legal:matter-workspace list`, Claude is instructed to go through `matters/*/matter.md` and pull status from each file's front-matter or first few lines. The resulting table has the columns Slug, Client, Matter type, Status, Opened and Active, with `*` on the active matter. If `_archived/*` holds any matters, they are shown under their own "Archived" heading.

**Can a skill compare terms across several matters?**
It can when the `Cross-matter context:` flag in the practice-level CLAUDE.md is `on` and the user explicitly asks, for example to compare liability cap positions across the last five vendor matters. Without such a request, only the active matter is loaded even with the flag on.